Jonas keeps two hand-copied JSON schemas, one for a first review and one for later reviews. Last month he renamed a field in one and forgot the other. He also has no way to see which old issues were fixed.

The Claude Cookbook scheduled repository reviewer, written in Python for the Claude Agent SDK, builds its follow-up schema by merging `FIRST_REVIEW_SCHEMA`, the dictionary that requires `review_id`, `verdict` and `findings`:

```python
CONTINUITY_PROPERTIES = {
    "previous_review_id": {"type": "string"},
    "previous_finding_ids": {"type": "array", "items": {"type": "string"}},
    "resolved": {"type": "array", "items": {"type": "string"}},
}
FOLLOW_UP_REVIEW_SCHEMA = FIRST_REVIEW_SCHEMA | {
    "properties": FIRST_REVIEW_SCHEMA["properties"] | CONTINUITY_PROPERTIES,
    "required": [*FIRST_REVIEW_SCHEMA["required"], *CONTINUITY_PROPERTIES.keys()],
}
```

`previous_review_id` and `previous_finding_ids` point back at the earlier review, and `resolved` lists the previous finding ids that no longer apply. The shared half lives in one place, so the two schemas can't drift apart.